Trying to grab a stack trace from Claude Code, QA engineer Samir keeps ending up one character short or a few rows shy. He starts the highlight over each time, which is worse when the trace runs past the edge of the screen.

An active selection can be adjusted from the keyboard in the `Scroll` context, available when fullscreen rendering is enabled:

| Key | Action | Extends the selection |
| :- | :- | :- |
| Shift+Left | `selection:extendLeft` | One column left |
| Shift+Right | `selection:extendRight` | One column right |
| Shift+Up | `selection:extendUp` | One row up |
| Shift+Down | `selection:extendDown` | One row down |
| Shift+Home | `selection:extendLineStart` | To the start of the line |
| Shift+End | `selection:extendLineEnd` | To the end of the line |

The up and down actions scroll the viewport when the selection reaches the top or bottom edge. Samir can therefore keep pressing Shift+Down past the visible rows, then finish the last line with Shift+End.